**Q: Commands for managing Claude Code plugins?**

The plugins reference of the claude-automation-recommender skill (part of the claude-code-setup plugin in anthropics/claude-plugins-official) gives three:

```bash
# Install a plugin
/plugin install <plugin-name>

# List installed plugins
/plugin list

# View plugin details
/plugin info <plugin-name>
```

Use `/plugin install` with a name to add a plugin, which is an installable collection of skills, commands, agents and hooks. Run `/plugin list` with no argument to see which plugins are already installed. To read the details of one plugin, pass its name to `/plugin info`, as in `/plugin info hookify`.